Getting your MCP servers reachable again after a tunnel compromise in Claude Enterprise doesn't involve reviving the old tunnel, since archiving it can't be undone. New tokens, a new CA (certificate authority) and connectors added again with new URLs are what bring service back. Any machine or cluster that an intruder might have reached gets rebuilt or swapped out ahead of the install. All of this makes up the step of setting up a new tunnel, which the Owner and the stack's engineer carry out jointly through the Helm or Docker Compose setup.